Honk's judge was a large language model step that checked whether the code changes from Spotify's Honk tool came out as intended. It mattered a great deal in the first iterations: Niklas Gustavsson, Spotify's Chief Architect and VP of Engineering, said it moved the success rate on pull requests from roughly 20–30% to 80%, figures he qualified with "if I remember the numbers correctly." Spotify has since eliminated the judge. Gustavsson said the agent and the models, going back to Claude 3 or 4, got good enough that it wasn't needed anymore.